A consultant preparing a client briefing on economic risks had heard that betting odds can add something to conventional forecasts. He was unsure what tasks a feed of such odds would actually support in his day-to-day work with Claude.

The listing for Lukka Prediction Markets Data MCP names five typical uses. The first is finding out what markets exist on a given topic. The second is comparing implied probabilities across venues, and the third is tracking how a market's pricing moved. Fourth comes measuring trends in open interest and volume. The last is treating market-implied odds as a signal alongside other research. For the briefing, the consultant could start by asking which markets cover his client's risks, check how their prices had shifted, and then place those odds next to his other evidence.